With Claude 4.5 models and newer, a request is not rejected just because input tokens plus `max_tokens` exceed the context window size. Provided the input itself fits, the Claude API accepts it and the model starts generating. Should the output grow until the context window is full, generation ends there and the response reports this value:

```
stop_reason: "model_context_window_exceeded"
```